# The Adoption Levels in Anthropic's Claude Cowork Framework

Anthropic's guide "Deploying Claude across your organization" tracks adoption of Claude Cowork in numbered levels and maps them to three rollout phases. Evaluate (Month 1) gets champions, the early adopters who lead the pilot, to Level 1. Pilot (Months 2-3) gets them to Levels 2-3, and Scale (Months 4-6) brings the department to Level 4. Audience, motion and success signal differ from phase to phase.

Level 0 is chat, and users stay stuck there when no systems are connected. Connected systems are what make Level 1 possible, so the guide advises connecting data sources early. It adds that pre-built plugins are much more useful with real data and organizational context, as with a sales plugin that reads a critical Salesforce dashboard.

A sales rep illustrates the middle levels. She crosses from Level 1 to Level 2 when her manual call-prep routine becomes a /call-prep skill, and she reaches Level 3 when that skill is scheduled ahead of every calendar event tagged "external."

Level 4 is defined as "a curated, maintained bundle of skills, subagents, and connectors that defines how a department works with Claude." It changes where newcomers begin: a new hire who installs the department's plugin on day one starts at Level 2, not Level 0, which the guide says raises the floor for the whole team.

A single skill can reach beyond its level. The guide calls the custom skill of Zapier's product marketing team "a Level 2 asset doing Level 4 work," because the team's product marketing (PMM) context travels with the tool and anyone on the team can pick it up.